Linked billing refusals, where the Claude API rejects a request because Anthropic can't bill the linked customer, usually trace to one of three causes. The first is a limit: the customer reached the spend cap they set for the developer's app, or their organization reached its monthly spend limit. The second is that no credit on the customer's account can pay for the request. The third is that the connection between the customer's Claude organization and their user profile has ended. Linked billing is in beta.